**Letter to a new teammate: how our Slack credential is built and refreshed (Claude Managed Agents, Ruby SDK)**

Hi Dana,

You'll inherit the code that gives our agent access to Slack's MCP server. It uses the `client.beta` Managed Agents methods in the Ruby gem, in a fixed order: `client.beta.vaults.create` makes a vault (a holder for MCP credentials), `client.beta.vaults.credentials.create(vault.id, ...)` fills it, and `client.beta.sessions.create` receives `vault_ids: [vault.id]`. The vault is labelled `display_name: "Alice"` and the credential has its own label, `display_name: "Alice's Slack"`.

The `auth` hash is easiest to read from the inside out:

```ruby
token_endpoint_auth = {type: "client_secret_post", client_secret: "abc123..."}

refresh = {
  token_endpoint: "https://slack.com/api/oauth.v2.access",
  client_id: "1234567890.0987654321",
  scope: "channels:read chat:write",
  refresh_token: "xoxe-1-...",
  token_endpoint_auth: token_endpoint_auth
}

auth = {
  type: "mcp_oauth",
  mcp_server_url: "https://mcp.slack.com/mcp",
  access_token: "xoxp-...",
  expires_at: "2026-04-15T00:00:00Z",
  refresh: refresh
}

credential = client.beta.vaults.credentials.create(
  vault.id, display_name: "Alice's Slack", auth: auth
)
```

Three hashes, each inside the next. Keep `scope` as one string with spaces between the scopes, and keep the quotes around `client_id`.

When a token refresh gives us new values, we rotate the stored credential:

```ruby
client.beta.vaults.credentials.update(
  credential.id,
  vault_id: vault.id,
  auth: {
    type: "mcp_oauth",
    access_token: "xoxp-new-...",
    expires_at: "2026-05-15T00:00:00Z",
    refresh: {refresh_token: "xoxe-1-new-..."}
  }
)
```

That call sends the type, the fresh access token, the later expiry and the fresh refresh token. It needs both the credential ID and the vault ID, so we save the two when they're created.

See you Monday,
Marco